**Analyst's lookup sheet: searching stored attestation events**

This sheet is for analysts who search Compliance API `org_security_control_attestation_updated` activities after a pipeline has converted them to Open Cybersecurity Schema Framework (OCSF) 1.6.0 events with Anthropic's mapping. An attestation is a person's statement about one of the organization's security controls. An attribute is missing from an event when the activity's field was absent or `null`.

**What happened.** Filter on `type_uid`:

| `type_uid` | OCSF activity | Original `action` |
| --- | --- | --- |
| `300401` | `1`, Create | `attested` |
| `300403` | `3`, Update | `changed` or `renewed` |
| `300404` | `4`, Delete | `cleared` |
| `300411` | `11`, Deactivate | `lapsed` |
| `300499` | `99`, Other | any other value, repeated in `activity_name` |

A search for renewals alone cannot rely on `300403`, since changes share that number. Filter on `unmapped.action`, which keeps the original value.

**Which control, and what value.** The control's identifier (`control`) is in `entity.uid`. The attestation's value (`status`) is in `entity.data.status`, and its end date (`review_date`) is in `entity.data.review_date`. The value before the change (`previous_status`) sits in `unmapped.previous_status`. All four are unchanged copies.

**Who did it.** For a `user_actor`, `actor.user.uid` holds the user ID, `actor.user.email_addr` the email address, `src_endpoint.ip` the IP address and `http_request.user_agent` the user agent. For a `system_actor`, `actor.app_name` holds the value of `actor.service`.

**When.** `time` is the activity's `created_at` as whole milliseconds since the Unix epoch, truncated. `metadata.original_time` preserves the RFC 3339 string exactly. `metadata.logged_time` is a different moment, the time your pipeline stored the activity (`stored_at`), in epoch milliseconds.